An IT administrator is drafting the company's Claude Code configuration in a spreadsheet. Two columns remain empty. She does not know which value wins when settings disagree, and she is unsure whether every option is available through ordinary configuration.

Both gaps concern Claude Code settings. Those settings have an order of precedence, meaning a ranking that determines which one takes priority. They also include keys that are managed-only. The Claude Code settings reference covers precedence and includes every managed-only key, so she can fill in both columns from it without guessing. Claude Academy's AI-native SDLC playbook, which lists enterprise controls in rough rollout order, places settings and precedence second, directly after setting up Claude Code for the organization and before server-managed settings.